**Honest beginner question: has Anthropic written up how Claude Mythos 5 was tested for safety, and what would that document even be called?**

The document you want is called a system card. It's where the safety evaluations for Claude Mythos 5 are documented, and you can read it at https://www.anthropic.com/claude-fable-5-mythos-5-system-card.

Don't be thrown off by the second name in the URL. This system card is a joint one that covers Claude Fable 5 along with Claude Mythos 5. The two are the same model, with the same specifications and pricing. Claude Mythos 5 is the one offered for defensive cybersecurity work to organizations verified through Anthropic's verification programs. Note the version number too: the card at that address is for Claude Fable 5 and Claude Mythos 5, while the current Mythos model is Claude Mythos 5.2.